A sandbox turned on solely by Claude Desktop's own policy leaves saved logins such as `~/.ssh` readable to Code session commands, provided `blockReadsOutsideWorkingDirectories` isn't hiding them. From Claude Desktop 18.57950.2, the result differs if Claude Code's own settings enable the sandbox or its managed settings tighten it: the logins become unreadable, and a command that needs them, like `git push` over SSH, fails. Nothing in the resulting error mentions the sandbox, so the clue is a message such as `Permission denied (publickey)`.